Current State of the Market and Technology Trends are parts 1 and 3 of the Trend Analysis Framework in `/market-trends`, a slash command of the research-agent demo in anthropics/claude-agent-sdk-demos. Current State of the Market covers market size and growth rate, key players and market share, and recent significant events. Technology Trends covers new technologies entering the market, technology adoption curves, and disruption potential.